A `code` block in a Claude apps gateway policy holds Claude Code settings and can extend them to Claude Desktop's Code tab, under conditions. The policy must include a `desktop` key, which may be empty, and users' machines need setup before the settings take effect there. Web search also turns off in Claude Desktop. The key requires gateway v2.1.296 or later. This policy denies reading `.env`:

```yaml
managed:
  policies:
    - match: {}
      code:
        permissions: { deny: ["Read(./.env)"] }
      desktop: {}
```